**Which file or flag defined this Claude Code permission rule?**

A rule flagged by a Claude Code warning has to be fixed where it was written. Claude Code records an origin for the rule: one from a `--disallowedTools` value reads `From CLI argument`, one from managed settings reads `From enterprise managed settings`, and one from the project's local settings reads `From project local settings`. To see that origin, run `/permissions` in the session, select the rule, and read its details.